To fix `only when the call's tool is a custom tool that the request defines`, a 400 error of the Claude Messages API's async tools, first identify the call's tool. If it isn't a custom tool, as with the wait tool or the bash tool, its calls can't be async: replace the call's results in `messages` with one final result, sent once the tool has finished. If it's a custom tool whose definition you removed from the request, put the definition back and keep it in every later request, even after the call has ended.